Every request that Lena, a QA engineer, sends to her company's Confluence Cloud site comes back as a 404. Her Jira script works against the same Atlassian site, and she copied its base address, so she can't see what changed.

The copied address is the cause. The confluence-api skill's endpoint reference in Anthropic's claude-tag-plugins repository states that the Confluence API lives under the `/wiki` prefix, not the site root, and that a missing `/wiki` gives 404s on every call. Jira on the same site is at the root, with paths of the form `/rest/api/3/...` and no `/wiki`.

Lena fixes it by setting her base to the `/wiki` root:

```
CONFLUENCE_BASE=https://your-domain.atlassian.net/wiki
```

Both Confluence API versions hang off that base: v2 under `/api/v2/` and v1 under `/rest/api/`. Her Jira script keeps its original address.